"The last refusal stands" describes how a manual refusal retry loop on the Claude API ends when no model answers. The loop sends one request to each model in a list, such as `claude-haiku-5-5` and then `claude-sonnet-5-5`. If all of them decline, the final response still has a `stop_reason` of `refusal`. At that point the application shows the user a message of its own.